Retrieval is the technique to reach for when a Claude application has to keep its context consistent. It grounds Claude's responses in a fixed information set, so each answer starts from the same body of material. Chatbots and knowledge bases are the typical tasks that call for it. In Anthropic's IT support example, the fixed set is a group of help articles placed in the prompt, covering an Active Directory password reset and a VPN connection, and Claude is told to consult those articles when helping users.